A volunteer maintains an SDK for the Model Context Protocol (MCP) whose releases support several protocol revisions. After a feature is deleted from the specification, a contributor opens a pull request that strips it from every release branch, assuming the protocol demands this.

SEP-2596, the MCP lifecycle policy created on 2026-04-17, makes no such demand. Removal from the specification does not oblige an SDK to drop the feature from releases that continue to support an earlier revision in which it was Active or Deprecated. That timeline is governed by the SDK's own revision-support policy.

The maintainer can keep the code in those releases and decide when to delete it according to her project's policy. One limit still applies: implementations targeting the next Current revision, from which the feature is absent, MUST NOT depend on it. For authoritative requirements she should check the current MCP specification, as SEP-2596 is a historical record.